**Q: For an A/B on cost, could one Claude conversation do its first half at medium effort and its second half at low, so the context is shared?**

That design contaminates the measurement. On the Messages API, changing top-level effort mid-conversation can invalidate all or part of the prompt cache, and that invalidation noise lands in the effort arm's numbers, where it looks like a cost of the effort level itself. A raw-API probe on a current top-tier model re-billed the full prefix on 3 of 3 effort switches and on none of 9 same-effort continuations. Keep effort fixed for the whole of any session whose cost you are measuring, and give each effort level its own session.